**Vanguard Advisor Tools: What the Connector Is and What It Returns**

Vanguard Advisor Tools is a connector, meaning a link that brings an outside company's data into Claude. It is listed in the Claude marketplace on claude.com, where its one-line summary reads "Access Vanguard models data and content from Claude." The "models" in that line are Vanguard's model portfolios, and bringing data about those portfolios into Claude is the connector's purpose.

The starting point for using it is a need to solve for a target portfolio. Given such a need, the connector returns detailed model portfolio data. The listing names four kinds of detail that this data includes:

- expense ratios
- asset class
- start date
- portfolio characteristics

Advisors are the intended users. According to the listing, the data is returned so that advisors "can research and compare solutions and move from analysis to implementation with conviction." That phrase is the listing's own description of the benefit, and it covers two activities: researching and comparing solutions, and then proceeding from analysis to implementation.

A connector offers its functions to Claude as named tools. The Tools list for Vanguard Advisor Tools has a single entry:

```
get_model_portfolios
```